**Format rules for the Token endpoint field**

The **Token endpoint** field in the Claude Tag console takes the address where your authorization server issues access tokens to Claude. The address can be at most 256 characters long. A path is allowed, as long as it has no spaces or special characters. It must not include a port number, a query, a fragment, or sign-in details. If the address contains `:443`, the console drops it.